The default effort level is the one that a Messages API request gets when it sets no `output_config.effort`, and it is model-specific.

| Default | Models |
| --- | --- |
| `medium` | Claude Opus 5.5, Claude Sonnet 5.6, Claude Haiku 5.5 |
| `high` | Claude Fable 5.1, Claude Fable 5, Claude Opus 5, Claude Opus 4.8, Claude Opus 4.7 |

For six of these eight models, the default doubles as the recommended place to start. Claude Opus 4.8 and Claude Opus 4.7 are the exceptions: their coding and agentic work should begin at `xhigh`.